**`/v1/user_profiles/{profile_id}/providers/aws/bedrock_workspaces`: request requirements**

This Anthropic endpoint joins one end customer's Amazon Bedrock project to that customer's user profile for Enterprise Frontier Safeguards (EFS). It is used by platforms, meaning companies that serve Claude to their own customers through Bedrock.

- **Method:** POST, with the profile's ID in the path.
- **Body:** `workspace_arn` (the project's ARN) and `application_token`.
- **Beta header:** `anthropic-beta: user-profiles-bedrock-workspaces-2026-10-21`.
- **Credential:** it must belong to an Organization Admin.

The Anthropic SDK offers no method for this endpoint, so the call is made as a custom request.